Keep, fix, revert or, for an unclear result, rerun: the person chooses among these after each change to a multi-agent system, and Claude only recommends. To reach that point, Claude isolates the single change in a branch or commit, scores it with the eval as a new variant, and compares it with the most recently kept variant using `scripts/compare.py`. The numbers and the decision are then written under "Changes" in `single-loop/PLAN.md`, where the item gets ticked. This is the per-change loop of the single-agent-loop skill in Anthropic's anthropics/single-agent-loop-kit repository.